**From a machine failure to the next production report**

Getting from a stopped machine to the next production report involves a point where a person has to work on the physical equipment, so the sequence pauses there by nature, at step 4. Along the whole way, the diagnosis remains advisory. Claude for Manufacturing calls this sequence Chain 4, "Breakdown to next report." The skill on the receiving side is `daily-production-report`, and the skill that opens the chain as step 1 and feeds it is `breakdown-diagnosis`.